**Q: What would a healthcare organization use ToolUniverse with Claude for?**

A healthcare organization can put the ToolUniverse integration to work on precision medicine initiatives and on pharmacogenomics research. It supports clinical trial design and optimization, including patient selection, and it can improve strategies for patient stratification. Teams can also use it to extract prognostic and predictive biomarkers from multimodal healthcare datasets. The integration is a desktop extension in the Claude Desktop App that gives Claude access to more than 600 vetted scientific tools, among them ClinicalTrials.gov, ClinVar, and FDA databases.